Reactive unlink detection, in Linked billing under the Claude Platform OAuth beta, waits for a refused request. It has two steps: work out what caused the refusal of the request that bills the customer, then check whether that customer is still linked. The back-end status check is `GET /v1/user_profiles/{id}`, called with your operator service account's access token. This is one of three timings that a product can pick; the other two are checking before billing and checking on a schedule.